**I'm new to QuickDesign's UGC video workflow. Why does the look of one still image matter so much when the deliverable is a video?**

The still image is what the video starts from. In the workflow that the QuickDesign skill describes, the avatar photo edited with `nano-banana-2` becomes Segment 1's `@Image1`, the reference image passed to Seedance R2V (reference-to-video, which the QuickDesign CLI lists under Seedance 2.0). Seedance derives its first frame from that image. The skill says that if the edit looks "AI-rendered polished" rather than like a "real creator selfie", the entire 12-second video inherits the polished feel and the UGC authenticity, the sense of a real creator's own clip, is lost.